A construction-estimating product uses `claude-haiku-5-5` for quick lookups and `claude-opus-4-8` for full bids, running through Google Cloud. Its developer wants to learn why repeated prompts sometimes miss the prompt cache, and first checks that one approach covers both models.

Cache diagnostics, which compares consecutive requests through a `diagnostics` object, covers both. It is stable on two platforms: the Claude API and Claude Models on Google Cloud (Anthropic managed). The supported models are:

- Fable: `claude-fable-5`, `claude-fable-5-1`, `claude-fable-5-2`
- Mythos: `claude-mythos-preview`, `claude-mythos-5`, `claude-mythos-5-1`, `claude-mythos-5-2`
- Opus: `claude-opus-4-5-20251101`, `claude-opus-4-6`, `claude-opus-4-7`, `claude-opus-4-8`, `claude-opus-5`, `claude-opus-5-5`, `claude-opus-5-6`
- Sonnet: `claude-sonnet-4-6`, `claude-sonnet-5`, `claude-sonnet-5-5`, `claude-sonnet-5-6`
- Haiku: `claude-haiku-4-5-20251001`, `claude-haiku-5-5`

On the Anthropic-managed Google Cloud offering, the developer includes the object on every turn and passes the previous response's `id` as `previous_message_id` (`null` on the first turn).